The Quality Register banner in the Claude for Manufacturing plugin is a scope notice that always comes first on the register, the dashboard listing nonconformance reports (NCRs). It reads: "Tracks NCRs run through this plugin since [date of the oldest record]. Not your full quality library." The bracket is filled with the date of the oldest stored record. Its job is to stop a manager from taking a header count such as "3 open" as the total of every open NCR at the plant.